**Q: We're on Bedrock. Can I take a cost-cutting plan written for the first-party Anthropic API and apply it as is?**

Not without checking it first. Claude feature availability varies by platform, so the platform your code targets filters which cost-optimization levers (the changes that reduce spend) are on the table at all. The platforms to tell apart are the first-party Anthropic API, Claude Platform on AWS, Claude Models on Google Cloud (Anthropic managed), Bedrock, Vertex, and Foundry. Claude Platform on AWS and Bedrock are separate entries in that list, so be precise about which one you use. The Claude API cost-optimization workflow establishes the platform at the start, as part of its scope.